**How do I get past the Python SDK's long-request ValueError?**

*I know the Claude API Python SDK raises `ValueError` on non-streaming calls with a big `max_tokens` that it expects to exceed roughly 10 minutes. I need long outputs, so shrinking `max_tokens` is out. What are my options?*

Three things suppress the guard. You can pass `stream=True` to `messages.create()`, which returns raw events with no final-message accumulation. You can use the `messages.stream()` helper. Or you can explicitly override `timeout`.

The helper is the recommended way to stream, and it still hands you a complete message:

```python
with client.messages.stream(
    model="claude-opus-5-6",
    max_tokens=64000,
    messages=[{"role": "user", "content": "Write a story"}]
) as stream:
    final_message = stream.get_final_message()
```

When weighing the `timeout` route, remember why the guard exists: idle connections drop.